Pressure from enterprise customers, who wanted more sophisticated features, is what turned a document chat interface into a multi-channel support automation platform. The product that took this path is Chatbase, founded by Yasser Elsaid. By the time Anthropic profiled it in a Claude Platform case study, it was helping companies automate customer support on several channels.